**Predict the outcome: four moves against a capped Claude Managed Agents session**

Each scenario involves a Claude Managed Agents session created with a budget, a hard cap on its list cost (usage priced at public list rates). Guess the result before reading it.

**A. Every thread is paused at the cap, and an operator sends `user.interrupt`.**
Result: no error and no effect. The interrupt is accepted, then ignored, and it never appears in the event list.

**B. A custom tool call was in flight when the cap was reached, and the client sends `user.custom_tool_result`.**
Result: accepted. It is one of four settle events, which resolve work already in progress: `user.tool_confirmation`, `user.tool_result`, `user.custom_tool_result` and `user.interrupt`. At the cap nothing else is accepted, and none of the four restarts the session.

**C. In a multiagent session, one thread is at `budget_reached` while another waits on a tool confirmation. What does the session report?**
Result: `requires_action`. A pending tool ask outranks the cap at the session level. The client answers it in the normal way, here with `user.tool_confirmation`, because the budget does not block settle events.

**D. The session is updated with `budget: null`, and a listener looks for a "budget removed" flag on the event stream.**
Result: it finds none. The `session.updated` event signals the removal by carrying `budget: null` itself. The paused work resumes automatically, and the session now has no cap and can never be given one again.